A frontend reviewer leaves a comment about a mishandled edge case and would rather not wait a day for the author to fix it. According to Anthropic's AI-native SDLC playbook, what she can do depends on how Claude is installed. With the claude-code-action, which runs in the team's own CI, a reviewer or the author tags @claude on the review comment. Claude addresses it and pushes the fix, and the PR thread records both the request and the change. In the managed Code Review service, commenting `@claude review` requests a fresh review instead. For PRs that Claude opened, teams go further with a custom slash command that sweeps unresolved review comments and failing checks and pushes fixes, repeating until the PR is green and waiting only on code owner approval.